Exposing a C# method so that an LLM can call it through a Model Context Protocol (MCP) server takes attributes at two levels. First, the file imports `System.ComponentModel` and `ModelContextProtocol.Server`. The method then carries `McpServerTool` together with a `Description` of what it does, and the class around it, for example the quickstart's static `WeatherTools`, carries `McpServerToolType`.

```csharp
using ModelContextProtocol.Server;
using System.ComponentModel;

[McpServerToolType]
public static class WeatherTools
{
    [McpServerTool, Description("Get weather forecast for a location.")]
    public static async Task<string> GetForecast(
        HttpClient client,
        [Description("Latitude of the location.")] double latitude,
        [Description("Longitude of the location.")] double longitude)
    {
        // ...
    }
}
```